**`claude -p` and standard input**

`claude -p`, the non-interactive mode of Claude Code, reads stdin. A script can pipe data into the command and redirect Claude's response to a file. Piped input is limited to 10MB. The command below feeds a build log to Claude and saves the explanation in `output.txt`; the name `build-error.txt` stands in for a file from your own project.

```bash
cat build-error.txt | claude -p 'concisely explain the root cause of this build error' > output.txt
```